**`startupTimeoutSec` for managed MCP servers in Claude Desktop**

`managedMcpServers[].startupTimeoutSec` is an integer subfield in Claude Desktop's managed configuration, added in v1.19367.0 on 2026-07-07. It gives the maximum wait, in seconds, for a managed MCP (Model Context Protocol) server to start and list its tools. The limit covers both of those steps, and it is set on an individual entry of the `managedMcpServers` list.